**Code review: a sync job for a Claude Tag Bundle**

This Python job uses the Claude Tag API, a beta for Claude Enterprise organizations only. It sets the GitHub repositories on a Bundle, which gives Claude repository access wherever it's attached in Slack.

```python
client = anthropic.Anthropic()

result = client.beta.organization.claude_tag.bundles.repositories.update(
    "capp_011CZkZjLP1cWxj5EtMmdgbq",
    repositories=["acme-labs/*", "acme/web"],
    read_only_repositories=["acme/api", "acme/docs"],
)

for repository in result.read_only_repositories:
    print(repository)
```

The author's description reads: "We limit manual changes, so these lists stay fixed after the job runs. The response doubles as our complete access record."

**Comment 1, on "stay fixed."** Limiting manual changes doesn't freeze the lists. People can edit them in claude.ai regardless, and no lock exists. Whichever change happens last prevails, so a teammate's edit after this run overrides the job.

**Comment 2, on the hard-coded names.** The same rule works in the other direction. This request replaces both lists, so it removes anything that a teammate added in claude.ai and that the code omits. Please refresh the stored names from a new `retrieve` call first. An addition made after that read would still be removed.

**Comment 3, on "complete access record."** Write grants in `repositories` and read-only grants in `read_only_repositories` don't add up to everything a Bundle can reach. Even a Bundle with two empty lists might retain access, for instance to repositories under a personal account. Please call the output "listed repositories."

**Comment 4, on change history.** The response shows the lists after the update. To follow changes, use the Claude Tag Activity Feed, where changing a Bundle's repositories records an event.